An escape-room franchise notices that its puzzle-design assistant sometimes continues a thread without its earlier reasoning, yet the logs show only successful requests. The assistant runs on Claude Fable 5.2, and some saved threads get reopened from another franchisee's account.

Two silent drops can explain it. When a router switch, a client-side retry or a classifier refusal fallback (a re-run of a declined request on another model) lands on a model that can't read Claude Fable 5.2's `thinking` blocks, the API removes them. That request succeeds, and the dropped input tokens aren't billed.

The API also drops Claude Fable 5.2 thinking blocks that a different account produced. To keep the reasoning in a stored conversation, the franchise replays it through the account that created it or through an account linked to that one.